**Widgets and tools compared: the AccuWeather® plugin for Claude**

The Claude marketplace listing for AccuWeather® describes the plugin through two inventories. One names eight widget features in plain language, and the other gives nine tool identifiers. Going by their names alone, eight of the tools pair up with the eight widget features:

- Current Conditions: `widgets-current-claude`
- MinuteCast™: `widgets-minutecast-claude`
- Today/Tonight: `widgets-todayTonightForecast-claude`
- Hourly Forecast (12 hrs): `widgets-hourly-claude`
- Daily Forecast (10 days): `widgets-daily-claude`
- Historical Weather: `widgets-historical-claude`
- Interactive Radar Map: `widgets-map-claude`
- Government Alerts: `widgets-gov-alert-map-claude`

This pairing is a reading of the names, since the listing presents the two inventories separately. The ninth tool, `widgets-search-claude`, has no counterpart among the eight widget features. Its name instead echoes another statement in the listing, which says that users can search any location worldwide. The same sentence says that users can explore historical weather data and climate normals, a capability whose wording overlaps with the Historical Weather widget.

The inventories also differ in what they reveal. Time spans appear only with the widget features, where the hourly forecast is given as 12 hours and the daily forecast as 10 days. The identifiers carry no spans, but they follow one pattern: each begins with `widgets-` and ends with `-claude`. Only `widgets-todayTonightForecast-claude` contains capital letters.